# Comparison: How the Earnings-Analysis Skill Treats Contrasting Outcomes

Several steps in the earnings-analysis skill, which belongs to the earnings-reviewer plugin in Anthropic's financial-services repository, branch according to what a company reported. The branches are set side by side here.

**Beat versus miss (Step 5, for each key metric)**

| Beat | Miss |
|---|---|
| What drove the outperformance? | What went wrong? |
| One-time or sustainable? | Company-specific or industry-wide? |
| Did management guide higher? | Is management taking corrective action? |
| How is the thesis affected? | How is the thesis affected? |

**Guidance given versus not given (Step 8)**

Guidance is management's own forecast. When it exists, Claude compares it with prior guidance, internal estimates and Street estimates, identifies its key assumptions, and assesses credibility by asking whether the company has a track record of sandbagging (guiding low) or beating. When there is none, Claude says so explicitly and supplies an independent outlook based on results and commentary.

**Large versus small estimate changes (Step 10)**

A significant change, above 5%, usually moves the price target. A marginal change, below 5%, may leave the target maintained. A stronger or weaker thesis may move the target even when estimates have not changed.

**Upgrade, downgrade or no change (Step 11)**

| Results | Guidance | Rating action |
|---|---|---|
| Significantly better than expected | Raised | Consider upgrade |
| Significantly worse | Cut | Consider downgrade |
| Inline or mixed | No condition stated | Usually maintain |

Three further considerations feed the rating decision: how the stock reacted, whether valuation looks expensive or cheap relative to the new estimates, and whether the risk/reward asymmetry has shifted. The repository says that its agents do not make investment recommendations and that every output is staged for human sign-off.